Getting messages into a Claude Code session does not always mean writing a channel server, the MCP server that delivers outside events to Claude. Someone who would rather use an existing channel than build one has four that come with the channels research preview: fakechat, iMessage, Discord and Telegram. On Team and Enterprise plans, the organization first has to enable channels explicitly.